A construction-estimating startup keeps a shell startup file that exports an API key for daily development. Its admin signs in to read a message that Anthropic flagged, runs the script in the same terminal, and wonders why the client isn't using the credential just obtained.

The exported variable is in the way. On Claude Platform, reads of flagged messages through the beta Safety Cases API use an access token with the `flagged_messages:read` scope. The CLI and the SDK find that token themselves, from the CLI sign-in or from Workload Identity Federation settings. Certain environment variables override it, so they have to be cleared first: `ANTHROPIC_API_KEY`, `ANTHROPIC_AUTH_TOKEN`, and any other variable that overrides the token.

```bash
unset ANTHROPIC_API_KEY ANTHROPIC_AUTH_TOKEN
```

After that, a Python client built as `anthropic.Anthropic()` with no arguments picks up the token.